**Q: My script calls `claude -p` and depends on an OAuth-protected MCP server. I figured I'd handle the login once the run gets going. Is that the right order?**

No, the sign-in comes first. For a `claude -p` run that uses a remote MCP (Model Context Protocol) server protected by OAuth 2.0, sign in to that server before you start the run, and do it on the same machine where the run will happen. An Agent SDK run follows the same rule.

Either of Claude Code's sign-in methods for HTTP and SSE servers does the job: run `/mcp` in an interactive session, or run `claude mcp login <name>` in your shell. For a server named `sentry`, that is:

```bash
claude mcp login sentry
```

Start the script once the login is complete.